**Q: I've always read refusal fields straight off `stop_details` in the beta types of the Anthropic Python SDK. It's always a refusal object, so that's safe, right?**

Not since version 2.25.0 of the Anthropic Python SDK, released on 2026-12-22. In that release, `stop_details` in the beta types became a union, meaning that it can hold one of several types rather than a single fixed shape. The release also added `schema_enforcement_failed` to the beta `stop_details` types.

Code that reaches directly for a refusal's fields is relying on an assumption that no longer holds. Check the type of `stop_details` first, and read the refusal's fields only once you know that the value is a refusal. The change to a union was announced for the beta types.